# A per-server tool call timeout in Claude Desktop

When one managed MCP server needs a longer or shorter wait per tool call than `mcpToolTimeoutSec` gives, that server's entry can carry its own limit. The option, introduced in Claude Desktop v4.29.0 (2026-10-27), accepts 5 to 3,600 seconds and works on local and remote entries. To let a single tool call take up to the maximum of one hour, add `toolTimeoutSec` to the entry under `managedMcpServers`:

```json
"toolTimeoutSec": 3600
```